**List Plugin Marketplaces and Get Plugin Marketplace (Claude API)**

List Plugin Marketplaces returns the plugin marketplaces that Plugins live in, newest first. It includes both the organization's own marketplaces and the personal marketplaces of its members. Get Plugin Marketplace is the companion endpoint in the Claude API, and it retrieves just one marketplace, identified by its ID.

```
GET /v1/organizations/plugin_marketplaces
GET /v1/organizations/plugin_marketplaces/{marketplace_id}
```